A single outbound connection from a lightweight, customer-deployed gateway is how agents get to Model Context Protocol (MCP) servers that sit in a private network and stay off the public internet. Traffic is encrypted end to end, and the design involves neither public endpoints nor inbound firewall rules. Anthropic announced this Claude Platform feature at Code w/ Claude London 2026 as a research preview called MCP tunnels.